A car-repair garage has an agent drafting repair quotes, and the PHP developer has three jobs on her list: show progress as it happens, look back at what happened earlier, and pass information in. Claude Managed Agents (under the PHP SDK's `beta` namespace) covers all three on one object, `$client->beta->sessions->events`. A session's activity is a series of events, and each job has its own method. `streamStream()` tails live events, `list()` returns past ones, and `send()` posts new ones, such as user messages or custom tool results. The live stream needs a streaming Guzzle transporter, because PHP's default buffered PSR-18 client never returns on it.

```php
$streamingClient = new GuzzleHttp\Client(['stream' => true]);
$stream = $client->beta->sessions->events->streamStream(
    $session->id,
    requestOptions: ['transporter' => $streamingClient],
);

$past = $client->beta->sessions->events->list($session->id);

$client->beta->sessions->events->send(
    $session->id,
    events: [[
        'type' => 'user.message',
        'content' => [['type' => 'text', 'text' => 'Quote the brake job']],
    ]],
);
```